**Listing extra directories in the status line**

After you bring more directories into a Claude Code session with the `/add-dir` command or the `--add-dir` flag, a status line script can show them. Such a script gets session JSON on stdin, and Claude Code displays whatever it prints. The extra directories are found in `workspace.added_dirs`. A session with no additional directories produces `[]` there, so the script can check for an empty array to decide whether to print anything.

```json
{
  "workspace": { "added_dirs": [] }
}
```